**Wi-Fi flakes out on our field laptops, and long reports streamed from `claude-opus-5-6` get cut off. What's the recovery routine?**

For Claude 4.6 and later models on the Messages API, use capture-and-resume, which has three steps:

1. Keep every piece of content that arrived successfully before the error.
2. Build a new request whose user message contains that partial response and tells Claude to continue.
3. Stream the new request to receive the remainder from the point of interruption.

Check the request type first. When the stream used structured outputs or strict tools, the partial output can't be built on, so throw it away and send the original request again. In other streams, the resume point is the most recent text block, because tool use and thinking blocks cannot be partially recovered.